**Reference: The Six Skills of the Operations Plugin**

In the Operations plugin from anthropics/knowledge-work-plugins, a skill is domain knowledge that Claude uses automatically when it is relevant. The plugin ships six of them.

**`vendor-management`** evaluates, compares and manages vendor relationships. Contracts, performance and risk are its focus.

**`process-optimization`** analyzes and improves business processes by identifying bottlenecks, reducing waste and streamlining workflows.

**`change-management`** plans and executes changes, whether organizational or technical. It deals with communication, training and adoption.

**`risk-assessment`** identifies, assesses and mitigates operational risks, working with risk registers, impact analysis and controls.

**`compliance-tracking`** tracks compliance requirements across audits, certifications, regulatory deadlines and policy adherence.

**`resource-planning`** plans and optimizes resource allocation. Its topics are capacity, utilization, forecasting and budget.

*Note on skills versus commands.* Skills should not be confused with the plugin's slash commands, which are explicit workflows that a user invokes. Capacity is a topic that appears on both sides. The `resource-planning` skill is applied by Claude automatically, whereas the `/capacity-plan` command is typed by the user:

```
/capacity-plan
```

That command plans resource capacity through workload analysis, headcount modeling and utilization forecasting. The user uploads team data or describes the resources available, and the command responds with utilization analysis, bottleneck identification and headcount recommendations.